Pairing a list of submitted prompts with batch results by index is a bug: the third result may belong to any of the requests. The Claude Message Batches API returns results in any order. Java code therefore gives each request an ID at creation and looks results up by that ID, which the Anthropic Java SDK exposes as `customId()`.

```java
// on the BatchCreateParams.Request builder
.customId("review-42")

// on each MessageBatchIndividualResponse
String id = response.customId();
```